A developer at a meeting-notes company has just registered a client's bucket from a script. The client's cloud team asks what they should run, and he starts drafting a homemade set of instructions.

He doesn't need to. Under Enterprise Frontier Safeguards (EFS), in beta on Claude Platform, the materials that a customer runs come from the Claude Console, even when the bucket was registered through the Admin API with `POST /v1/organizations/external_storage`. For Amazon S3, he gets the setup file and its commands from the Console, and he can review the file first by reading the Amazon S3 setup files. For Google Cloud Storage, he gets the Terraform file and two `terraform` commands, which carry the client's user profile ID, and sends them with the Cloud Storage setup steps. The client's team then runs what he hands over.